After a busy quarter, a legal operations specialist finds 23 open policy shortfalls on the team's list. The tables run long, and he cannot easily see which are serious, when they fall due, or who last worked on them.

The gap-surfacer skill in the regulatory-legal plugin of Anthropic's claude-for-legal repository tells Claude to offer a dashboard when the tracker surfaces more than about 10 open gaps. His 23 pass that mark. A colleague with only four open gaps can get the same offer, because it also applies any time the user asks.

The offer follows `## Outputs → Dashboard offer for data-heavy outputs` in the plugin's CLAUDE.md file, and it is shaped for gap data. It has three elements: counts by severity, a timeline of gaps by due date, and a sortable grid with owner, status and last-touched date.